Amara, a documentary editor, wants to evaluate an AI tool but has only a vague sense of what her films cost to make. She has been guessing from memory across many past jobs. The Production Lens Audit, an exercise in Claude Academy's AI Fluency for Creative Work course, starts somewhere firmer. Its first step is to pick one real project and break it into its real stages. For each stage, she names the Time, Effort and Resources it costs; these three are the production constraints, the baseline costs of creative work. Amara chooses her latest short film, lists the stages it actually went through, and writes three cost entries beside each. Only after that does the audit bring in an AI tool to compare against those entries.